**Where do I find a Claude smart report once it's done?**

Look under Analytics. Smart Reports is an item in Claude's Analytics sidebar, and selecting it lists reports, with finished ones marked Ready. The screenshot accompanying Anthropic's September 10, 2026 beta announcement showed that view with two reports marked Ready. A report doesn't arrive immediately: after an admin picks the team, time range, products and any questions, it takes a few hours. Smart reports are in beta on Claude Enterprise plans, and the feature is off until an Owner of the organization turns it on.